**Q: My agent seems to start from nothing whenever I open a new session. Am I right that the "Agents that remember" workshop at Code with Claude is aimed at exactly that?**

Yes, that is the problem it takes on. The workshop's description opens with this line: "Every time you close a session, your agent loses everything it learned." It then states two outcomes for the end of the 45 minutes. Participants will have an agent that remembers across sessions, and they will know how to set up the same thing for their own agents. To get there, they wire persistent memory onto a Claude agent and then use Dreaming to batch-consolidate past transcripts into structured recall.